Margaret supports a finance department whose accountants use Claude's agent for Office work. She would like to see one accountant's activity for a particular day, and to tell which Office product the work happened in.

Two objects in the Claude organization Analytics API describe this Office Agent activity. `AnalyticsOfficeMetrics` gives Office Agent activity metrics for a single user on a given day, broken out by Office product. `AnalyticsOfficeProductMetrics` gives Office Agent activity metrics for a single user on a given day within one Office product.

Both share the same unit of one user and one day, and they differ in breadth. Margaret reads `AnalyticsOfficeMetrics` for the accountant's day divided across Office products, and `AnalyticsOfficeProductMetrics` for the figures belonging to just one of those products.